**Keeping Claude reading a very quiet or very busy channel**

By default, Claude Tag uses its own judgment about which Slack channel messages deserve an answer, and it can stop reading a channel. That default is named **Respond automatically**. A team that likes this reply behavior but wants Claude to go on reading regardless of how little or how much traffic the channel has can select **Always awake**. Both are options of the channel's **How Claude participates** setting.